A mount failure for a memory store leaves almost no trace in a Claude Managed Agents (beta) session that runs on a self-hosted worker. The worker fails the work item, yet the session emits no error event. What you can observe is its state: soon after the worker claims it, the session is `idle` and its stop reason is `requires_action`. The explanation, such as an occupied path or an unwritable `/mnt/memory`, is recorded in the worker's log, so read it there.